During testing of an online book club site, the organizer switches her camera on and off, yet the other readers' screens never change. The volunteer who wrote the site asks what he left out.

Video rendering in the Zoom Video SDK for Web is event-driven, and the Zoom plugin's video-sdk/web skill (in Anthropic's knowledge-work-plugins repository) says an app must listen for events to render participant videos properly. The event for another participant's camera is `peer-video-state-change`. Its payload holds `action` and `userId`. On `'Start'` the app attaches the video and appends the element; on `'Stop'` it detaches it.

```javascript
client.on('peer-video-state-change', async (payload) => {
  const { action, userId } = payload;
  if (action === 'Start') {
    const element = await stream.attachVideo(userId, VideoQuality.Video_360P);
    container.appendChild(element);
  } else if (action === 'Stop') {
    await stream.detachVideo(userId);
  }
});
```